**Q: We have a huge tool catalog. Is there a way to keep all those definitions out of Claude's context until they're needed?**

The tool search tool on the Claude developer platform does this. Tools marked `defer_loading: True` start outside Claude's context. Claude searches your catalog, only the matching definitions load, and Claude calls the right one. The Building blocks workshop README in `anthropics/cwc-workshops` says tool search is generally available for catalogs up to 10,000 tools.

Its program `03_tool_search.py` demonstrates this with sixty admin tools, all deferred. The output shows `search →` when Claude queries the catalog, `loaded →` for the only definitions that entered the context, `call →`, and a token comparison on the last line.